**`@` references in `CLAUDE.md` and `AGENTS.md`**

An `@` followed by a path, such as `@docs/setup.md`, inside a `CLAUDE.md` or `AGENTS.md` file loads the referenced file too, up to five references deep. It can point anywhere in the sandbox, including `@/etc/hosts`. In a Claude Managed Agents (beta) cloud environment, those two files can load as instructions when the agent opens a file with `read`. They come from that file's directory and its parent directories, up to the sandbox's working directory. Disabling `read` is the only way to turn this off, so treat any repository, package or archive that an outsider can write as untrusted input.